**Q: We're moving from Team to Enterprise. My understanding is that Enterprise automatically means Anthropic retains none of our Claude Code data. Is that right?**

No, the standard Enterprise plan does not include that. For commercial users (Team, Enterprise, and API), Anthropic's standard retention period for Claude Code data is 30 days.

What you're describing is zero data retention (ZDR). It is available to qualified accounts for Claude Code on Claude for Enterprise, and your account team enables it on a per-organization basis after confirming eligibility. Until that happens, the standard 30-day period applies. Separately from Anthropic's retention, Claude Code clients keep session transcripts locally in plaintext under `~/.claude/projects/`, for 30 days by default, so that sessions can be resumed.